Under Inference hooks, the Claude Enterprise feature in which an organization's AI security server allows or denies prompts before inference, every request includes the whole conversation. A denied message therefore goes out again with each later message. If the server evaluates the whole transcript, it denies those later requests as well. The user continues by removing the denied content from what the app sends next, and that includes any file Claude would read again.